Before adding a secret through the Claude Console, check whether the client transmits it in the request body. If it does, the starting configuration will not work: environment variable credentials made there for Claude Managed Agents vaults (beta) fill headers only. The placeholder in the body, for instance in a form-encoded token request, would reach the service unreplaced and be rejected by that service's authentication. Turning on body injection in the form prevents this, and a later update with `{"injection_location": {"body": true}}` repairs it.